To learn why a read or write of a Claude organization's IP allowlist failed through the beta Admin API, parse the response as an ordinary Claude API error. A plain 400 points at a malformed request: a bad body, range, query parameter or `anthropic-version` header, with the offending field named in the message. More specific failures carry a code that your handler can branch on, along with supporting values such as `current_ip` or `ip_range`. Those values are found in `error.details`, and the code itself is at `error.details.error_code`.